# Troubleshooting: setup status and sign-in in Claude for Government

These entries are for tenant administrators of a Claude for Government deployment who have used the tenant setup wizard, the guided flow that prepares a new tenant for the rest of an agency.

## The Resume setup banner came back after setup was finished

**Cause:** The wizard does not record completion once and keep it. It reads the tenant's live state, so a later change can leave the readiness checklist unsatisfied. One such change is deleting the tenant's only routing rule, the rule that decides which organization a person lands in at sign-in.

**Fix:** Use the button on the **Resume setup** banner to open the wizard, go to the Finish step, and correct what the checklist shows as missing. The banner stays on the tenant admin pages until the checklist is satisfied again.

## It is unclear what remains to be done

**Fix:** Open the Finish step, which comes last in the wizard. It displays a readiness checklist that is live, so it reflects the tenant as it is configured at that moment.

## The required steps are done, but members cannot sign in

**Likely cause:** Single sign-on has not been connected. **Connect single sign-on** does not count as a required step, which makes it easy to pass over, yet members have no way to sign in without it. Until it is connected, only tenant administrators and Primary Owners can sign in, using a link sent by email.

**Fix:** Connect your identity provider on the Single sign-on step, then use **Test sign-in** on the same step to confirm that it works. If a new person still cannot sign in, check the routing rules, because someone who matches no rule cannot sign in at all.